**Q: Am I right that Claude Code finds plugin skills by itself, and doesn't load the whole skill up front?**

That's right on both counts. The skill-development skill in Anthropic's plugin-dev plugin describes this as auto-discovery: Claude Code scans the plugin's `skills/` directory and finds the subdirectories that contain a `SKILL.md` file. Loading then happens at three levels. Skill metadata, meaning the name plus the description, is always loaded. The body of SKILL.md is loaded when the skill triggers. References and examples are loaded when needed. A skill that hasn't triggered is therefore represented only by its name and description.